The CA maximum of a Claude Enterprise MCP tunnel is two certificate authorities (CAs) held at once. It belongs to the tunnel as a whole, so it stays the same whether the tunnel stack runs on one cluster or host or on several. Each install that uses a setup token adds a CA toward it. An Owner revokes a CA under **Certificates** by matching its fingerprint, but requests fail immediately on any install that still uses a revoked CA, until an Owner adds it again or you replace it.